`"mcp_servers": []` in an `agent_with_overrides` object removes the agent's MCP servers from one Claude Managed Agents session. Sent alone, it returns 400 if the session's effective `tools` still holds an `mcp_toolset` entry referencing one of those servers. The same request therefore needs a `tools` override without such entries. That list replaces the agent's tools in full, so it names every tool to keep. In the Python SDK:

```python
session = client.beta.sessions.create(
    agent={
        "type": "agent_with_overrides",
        "id": agent.id,
        "tools": tools_without_mcp_toolsets,
        "mcp_servers": [],
    },
    environment_id=environment_id,
)
```